Something in a freight-quote agent rewrites old messages, and Claude Sonnet 5.5 loses its earlier reasoning as a result. The developer suspects five different functions and has been disabling them at random.

A turn number narrows the search. Preserved thinking binds each `thinking` block to three parts of the request, so he logs a client-side digest of them per request: a hash of the canonical `system`, of the name-keyed `tools`, and of `messages` up to each replayed thinking block. Replaying the captures with `drop_block_probe.py` records the same digest and reports `first_break_turn` for each conversation.

He then compares `first_break_turn` against the code. The request where the digest changed is the request that follows the edit. The function to examine is whichever one ran between that request and the one before it.